**Deferred result retrieval in the Model Context Protocol**

When an MCP client needs to check on a request over time and collect its result later, the object it polls is a durable state machine holding that request's execution state. Every such object has a unique ID, and the server generates it. These objects are called tasks, and they come from the MCP Tasks extension described in SEP-2663 (created 2026-04-27, Final). Only certain requests can be augmented this way. Protocol changes made after finalization do not appear in SEP-2663, and authority rests with the current specification.